**`mcp.max_result_bytes`**

Lowering `mcp.max_result_bytes` makes a self-hosted Claude Managed Agents server store less of each result returned by a Model Context Protocol (MCP) tool. The setting belongs to the MCP server settings. The most that the server stores of a result is 8 MiB, and this setting is how you bring the stored amount below that maximum. Two related behaviors matter when tuning it: long results are shortened, so the model might read only part of what is stored, and responses over 8 MiB are refused.